**How far a Tool access choice reaches**

**Tool access**, reached from **+** in the Claude message box, sets when Claude loads the tools that connectors provide for acting in outside services. The option you select applies to the chat you are in, and its effect does not always stop there. Outside a project, the same option also becomes your **Connectors in new chats** setting in **Settings > Capabilities**. In a project, it can become that setting too.